An operations analyst keeps an inventory of the connectors that his team adds to Claude, with one column for the tools each connector's page names. A colleague has asked for a web scraping connector, and he needs to fill in that column correctly.

For the Apify connector, the entry is short. Under the heading "Tools", its Claude marketplace listing shows a single item:

```
readme
```

He records `readme` in lowercase, as it appears at claude.com/marketplace/plugins/apify-connector. The listing gives the name only, with no description of what the tool does.

He keeps this count apart from another figure on the same page. The listing mentions thousands of scrapers, crawlers and automations, and those are on Apify Store, Apify's marketplace. The connector's own Tools list in the Claude marketplace has one entry.